**Where to find which tools an agent called**

To see the tool calls that a Claude Managed Agents session made, read the session's event stream, where each appears as an `agent.tool_use` event with `evaluated_permission`. That stream is the record for tool calls even when the session's tools run in an NVIDIA OpenShell sandbox under a signed ceiling. They are not kept by the policy tooling itself, the openshell-policy reference in claude-quickstarts.